A plant's digital projects coordinator is holding off on a data merge until live links appear for the shop floor, inspection and scheduling tools. He asks when they are coming.

According to the data-consolidate skill in Anthropic's Claude for Manufacturing plugin, four inputs have no connector and never will. They arrive as exports to the Microsoft 365 folder:

- actual production output: MES (production system) export, CSV / XLSX
- downtime events: MES or historian export, CSV
- inspection / quality results: quality system export, CSV / XLSX
- planning / schedule: planning tool export, CSV / XLSX

The skill says, "File-only is the designed path, not the degraded one." The coordinator has nothing to wait for and can use the scheduled exports. Assets and maintenance work orders differ: they come from the CMMS (maintenance system) connector, or else from the maintenance export.